When a job comes up repeatedly, its steps or rules can be written down once so that they don't need to be worked out again each time. Claude opens those written instructions when the job at hand matches them, such as a request to edit a paragraph for clarity. That set of instructions is called a skill.